A developer contributing to Anthropic's Small Business plugin has checked two skills separately, and each gives a sound answer. Run back to back as one workflow, they hand the owner a wrong result, and she cannot find the bug in either one.

The file that addresses this is `small-business/shared/chain-seams.md` in the GitHub repository anthropics/knowledge-work-plugins. It documents defects that show up only when a command runs end to end. None of them exists inside any single skill, which explains why inspecting each skill alone turns up nothing. The guide puts it this way: "A chain is not its steps. It is the joins between them, and the joins are where the wrong answers live."

Her next move is to run the whole command and examine the seams, meaning the points where one step passes something to the next.